**`MCP_INSPECTOR_PERSIST_TOKENS`**

`MCP_INSPECTOR_PERSIST_TOKENS` is an environment variable of the MCP Inspector that limits which of the OAuth tokens it acquires are kept. It accepts three values:

| Value | Effect |
| - | - |
| `all` | The default; acquired tokens are kept. |
| `access` | No refresh tokens are kept. |
| `none` | You re-authorize on every run. |

Kept tokens go to the Inspector's secret store, which is the OS keychain when one is reachable.